**Letter to a colleague back from a long leave**

Dear Priyanka,

You asked how to catch up on Claude Platform before you touch our Claude API service again. I would read four things, in this order.

Open the Release Notes first: `https://platform.claude.com/docs/en/release-notes/overview.md`. The entries carry dates, so you can start from the week you left and read forward. That page tells you whether a model, feature, parameter or default was added or changed while you were away.

Next, look at where the models stand today. Models Overview (`https://platform.claude.com/docs/en/about-claude/models/overview.md`) shows every Claude model's current ID, context window, pricing and comparative latency together. Check the ID in our config against it instead of trusting your memory.

Your bookmark for Claude Fable points at `https://platform.claude.com/docs/en/about-claude/models/introducing-claude-fable-5.md`. That page covers capabilities, API changes and availability stages for Claude Fable 5 and Claude Mythos 5. The 5.2 generation has its own announcement under a different path, `https://platform.claude.com/docs/en/models/fable-5-2/whats-new-fable-5-2.md`, with capabilities, API changes and availability for Claude Fable 5.2 and Claude Mythos 5.2. Each page pairs a Fable model with the Mythos model of the same generation.

If all that persuades you that we should change models, go to the Migration Guide at `https://platform.claude.com/docs/en/about-claude/models/migration-guide.md`. Expect an index there, a list of per-model guides. Choose the guide for the model we would be moving to, and fetch that one as a second step.

See you Monday,
Tomas